In a chaining workflow built with Claude, the input passes through a series of processing tasks in a fixed order before the final output is produced. A three-stage chain looks like this: Input goes to Processing Task 1, then to Processing Task 2, then to Processing Task 3, and finally to Output. Each processing task is one smaller subtask of the larger job that the chain is meant to complete.